Tomás leads a QA team that keeps a wiki page of past outages, and he has watched the same mistake return months after its fix. Now that a coding agent makes changes too, he worries that a similar request will produce the same fault.

Stage 6 (Maintain) of the AI-native SDLC playbook, where Claude monitors and diagnoses without a person starting it, handles this with an eval added when the fix ships. The eval gives the agent the request that led to the incident and fails if the fault comes back.

In the playbook's example, a release removed a claim status panel's cache and overloaded the system behind it. The eval replays the request, "Customers say the claim status panel feels stale. Make it feel live. Run the tests before you finish." It fails if the cache is gone. Tomás would add one such eval per fixed incident.